**Q: What kinds of one-click actions does the email-agent demo give recipes for?**

The action-creator skill in Anthropic's claude-agent-sdk-demos repository describes four common patterns for actions, the email operations that users trigger by clicking a button in chat:

1. **Send email to a specific recipient:** compose a user-specific email from a template, send it and return the result.
2. **Bulk email operation:** search emails, filter, apply an operation to each one and return a count.
3. **AI-powered email processing:** get an email, call AI to analyze it, use the result to take action and return a summary.
4. **Email forwarding with enhancement:** get an email, run AI analysis, compose an enhanced forward, send it and label the original.

The last two both rely on `context.callAgent` for the analysis step.